**Two permissive defaults to replace on the gateway's EKS load balancer**

Left unannotated, the load balancer that the AWS Load Balancer Controller builds for Claude apps gateway on Amazon EKS has two loose defaults. Its listener uses a legacy policy that still accepts TLS 1.0 and 1.1, and the frontend security group that the controller manages allows `0.0.0.0/0`. The AWS example fixes each one on the Kubernetes Ingress. To rule out the old TLS versions, add `alb.ingress.kubernetes.io/ssl-policy: ELBSecurityPolicy-TLS13-1-2-2021-06`. To let in the corporate address range alone, add `alb.ingress.kubernetes.io/inbound-cidrs: <your-corporate-cidr>`.